Bus timetable changes at a transit operator are checked by an agent on `claude-opus-5-6`. Planners file two complaints: some connections deserve closer thought, and the agent inspects far more routes than one change warrants. The developer has been hunting for a single dial.

The Claude API has a separate control for each complaint. The effort parameter sets how thoroughly the model reasons about each step, which answers the first. A task budget caps the total work across the agentic loop, the full run of thinking, tool calls, tool results, and output, which answers the second. The two complement each other and share `output_config`.

Task budgets are advisory and in beta, so the Python SDK call on `client.beta.messages` also passes the header:

```python
output_config={
    "effort": "high",
    "task_budget": {"type": "tokens", "total": 64000},
},
betas=["task-budgets-2026-03-13"],
```